Every transcript that a shipping broker's exporter saves gets a header line with the app, the dates, and the cost code. The developer makes a second request per conversation just to fill in that header.

Those details are already in the first response. The Compliance API's local session messages endpoint (Claude Enterprise only) returns three top-level fields: `session`, `data`, and `next_page`. `data` is the paginated message array, `next_page` is the cursor, and `session` is a metadata envelope:

```json
{
  "type": "compliance_local_session",
  "id": "clls_01HxKpLmNoPqRsTuVwXyZaBc",
  "organization_uuid": "9a1e0000-0000-0000-0000-000000000000",
  "workspace_id": "wrkspc_01SvYKoWVRVHoEbwESNvzYdR",
  "user": {"id": "user_01GpKpLmNoPqRsTuVwXyZaBc", "email_address": null},
  "product_surface": "cowork",
  "created_at": "2026-07-09T14:02:11Z",
  "updated_at": "2026-07-09T14:02:38Z",
  "tags": {"cost_code": "CC-4410"}
}
```

`product_surface` names the app, the two timestamps give the dates, and `tags` holds the cost code. One item still needs another call: `user.email_address` is always `null` on this endpoint, so an email address comes from the list or retrieve endpoint.